Rolling out Claude Tag (beta API, Claude Enterprise organizations only) as code leaves two jobs outside Terraform, since no resource connects a Slack workspace or creates a Bundle. Both are possible in claude.ai. For the rest, the Anthropic provider has a resource per task. Attaching a Bundle to a channel or workspace uses `anthropic_beta_claude_tag_bundle_target`. Changing a workspace's settings uses `anthropic_beta_claude_tag_slack_workspace`. Setting up, configuring, or removing a channel uses `anthropic_beta_claude_tag_slack_channel`.